**Tutorials pass a tools list plus a client to Anthropic's MCP tool converter. I tried that in C# and can't find a matching signature. What's different?**

The C# helper takes only the client: `BetaMcp.ListToolsAsync(mcpClient)`. Its result is for use with `client.Beta.Messages.ToolRunner()`. The other client-side MCP helpers in C#, which convert Model Context Protocol (MCP) types to Claude API types, are `BetaMcp.Messages(messages)` for prompt messages, `BetaMcp.ResourceToContent(resource)` for a content block, and `BetaMcp.ResourceToFile(resource)` for a file object to upload. Confirm that you have two packages. The helpers live in the separate `Anthropic.Mcp` package, and the MCP client itself comes from the official `ModelContextProtocol` package:

```bash
dotnet add package Anthropic.Mcp
dotnet add package ModelContextProtocol
```